**`/model sonnet[1m]` before Claude Code v2.1.229**

`/model sonnet[1m]` selects the 1 million token context variant of the model behind the `sonnet` alias. Before v2.1.229, Claude Code rejected this command in one configuration: `ANTHROPIC_BASE_URL` pointed at an LLM gateway, a saved claude.ai login was the active credential, and Claude Code couldn't confirm usage credits on the account. In that setup, current versions don't check usage credits and leave the outcome to the gateway.